Start from no tools or from all of them? For a Claude Managed Agents (beta) specialist, the answer follows from its job. A reviewer wants three tools, so it begins with none and turns on `read`, `glob` and `grep`. A test writer has to edit and run code, so it begins with everything and turns off `web_fetch` and `web_search`. The starting point is `"enabled"` in `default_config`, and the exceptions are `configs` entries, both on the `agent_toolset_20260401` tool entry (Python SDK):

```python
reviewer_tools = [{"type": "agent_toolset_20260401",
    "default_config": {"enabled": False, "permission_policy": {"type": "auto"}},
    "configs": [{"name": n, "enabled": True} for n in ("read", "glob", "grep")]}]
test_writer_tools = [{"type": "agent_toolset_20260401",
    "default_config": {"enabled": True, "permission_policy": {"type": "auto"}},
    "configs": [{"name": n, "enabled": False} for n in ("web_fetch", "web_search")]}]
```